# Code review: a Claude Desktop Linux configuration for SSH-only Code sessions

The proposed `/etc/claude-desktop/managed-settings.json`, delivered by device management, adds SSH connections and turns off local Code sessions:

```json
{
  "sshHostAllowlist": ["*.dev.example.com"],
  "disableDesktopLocalSessions": true,
  "sshConfigs": [
    { "id": "lab", "name": "Lab box", "sshHost": "lab.example.org" },
    {
      "id": "build01",
      "name": "Build server",
      "sshHost": "build01.dev.example.com",
      "sshPort": "22",
      "startDirectory": "projects"
    }
  ]
}
```

**Allowlist.** `disableDesktopLocalSessions` set to `true` removes Code sessions that run on the device, so the allowlist has to cover the hosts users need. With SSH remote sessions off as well, nobody could start either kind of session. The domain entry allows the build server's domain, but not `lab.example.org`.

**First entry.** Claude Desktop selects the first `sshConfigs` entry for users who haven't selected or added a connection in the app. Here that is the lab host, which isn't allowed. An allowed host that everyone can use should lead. Check Claude Code's managed settings too, because Claude Code's entries come first.

**`sshPort`.** A quoted value is invalid. Claude Desktop would ignore this entry and keep the others, leaving only the lab host. In Claude Code's managed settings, the same mistake would drop the entire `sshConfigs` key with no message.

**`startDirectory`.** It needs Claude Desktop 20.12914.0 or later and a value beginning with `/` or `~/`. Users still confirm that they trust the folder.

Revised:

```json
{
  "sshHostAllowlist": ["*.dev.example.com"],
  "disableDesktopLocalSessions": true,
  "sshConfigs": [
    {
      "id": "build01",
      "name": "Build server",
      "sshHost": "build01.dev.example.com",
      "startDirectory": "~/projects"
    }
  ]
}
```